**When consistency fails against our saved checkpoint, my script assumes I passed something wrong, drops the checkpoint, and starts fresh. Reasonable?**

No, that logic hides the very event the check is there to catch. The Access Transparency transparency log (beta) is tamper-evident because a verifier that kept a checkpoint, a signed commitment to all entries so far, can demand proof that the current log still contains those entries unchanged and in order. If the log can no longer prove that it extends a checkpoint it once signed for your organization, the result is a verification failure. It must not be handled as a usage error.

Change the script so that it reports the failure. Discarding the saved checkpoint also cannot be undone through the Compliance API, which never serves historical checkpoints.